Turning off Console downloads of batch results is possible at two scopes: the organization level, or one workspace at a time. Access to a batch is already narrow, since only Console users permitted to view Workspace batches and API requests from the Workspace that created it can reach the batch or its results. The Message Batches API calls this confinement workspace isolation.